**Question:** I put `cache_control` on my advisor tool, so the advisor's own prompt gets cached between calls now, correct?

**Answer:** No, a different field does that. The advisor tool (`advisor_20260301`) in Claude's beta Messages API has both `cache_control` and `caching`. They share the same type, `BetaCacheControlEphemeral`, but they are separate fields, and `caching` is the one that governs the advisor's own prompt.

When `caching` is set, each advisor call writes a cache entry at the given TTL (time to live), so subsequent calls in the same conversation read the stable prefix. When `caching` is omitted, the advisor prompt is not cached. The field is optional, so you have to add it to the advisor definition yourself to get this behavior.